# Porting a driver: which methods become async?

Two developers at a coworking chain maintain a room-booking agent. One wrote its browser driver in Python, the other is rewriting it for Node and wants to know how to declare each method.

The driver extends `BetaAbstractBrowserToolset20260801`, the beta base class for Claude's browser use tool in Anthropic's Python and TypeScript SDKs. Anthropic's example Python driver uses ordinary synchronous methods, `def navigate`, `def screenshot`, `def left_click` and `def close`, alongside the `Anthropic()` client. The TypeScript example declares the action members `protected override async` with Promise return types. Its `close` is async too, but carries no `protected`:

```typescript
protected override async left_click(
  ctx: BetaToolsetCallContext,
  input: BetaBrowserLeftClickInput
): Promise<void> {
  await this.backend.click(input.target, input.tab_id);
}

override async close(): Promise<void> {
  await super.close();
  if (!this.backend.closed) {
    await this.backend.close();
  }
}
```

`backend` is your own wrapper around a browser automation library such as Playwright.